A value of `"user_deleted"` in a Claude API response marks the deleted object as a User. It appears in the `type` field, and for Users that field never holds anything else. Alongside it come `user_id` and a deprecated `id`. These three fields make up what a successful call to Remove User, `DELETE /v1/organizations/users/{user_id}`, returns after it removes a member from the organization.